**Briefing: bunq's choice of Claude and the results it reported**

**The company.** Founded by Ali Niknam in 2012, bunq is the second-largest neobank in Europe. It was built to serve people and businesses with an international lifestyle. Anthropic's customer story about the bank counts 20 million users across Europe, who use one app to spend, save, budget and invest.

**The selection.** bunq chose Claude after extensive A/B testing. In the bank's tests, Claude consistently excelled at the complex planning that bunq's support scenarios demand. It reasoned through multi-step problems and kept the precision that the bank's agentic workflows need. bunq's Machine Learning Engineering Lead summarized the outcome: "When we benchmarked the best models, Claude came out on top." The customer story does not say which Claude model version was tested.

**Support results.** The story credits Claude's reasoning with an 8% improvement in bunq's automated resolution rate. That gain brought total automation to over 80% of all support tickets.

**Engineering results.** bunq also adopted Claude Code. With it, new developers contributed meaningful code in 16 hours, where they had previously needed 40. The story reports this as a 60% reduction.

**Figures at a glance, as the customer story reports them:**

- Users across Europe: 20 million
- Improvement in automated resolution rate: 8%
- Share of support tickets automated: over 80%
- Time for a new developer to contribute meaningful code: 16 hours, down from 40